A managed Mac that picks up each new release of the Claude app without anyone starting the update is showing the default behavior of Claude Desktop for macOS. The app lands in the `/Applications` folder, and automatic updates stay active unless enterprise policies turn them off. Team and Enterprise administrators who want releases to stop arriving on their own use those policies to switch auto-updates off.